**The agent when the OS answers with a direct connection**

The agent, the Claude Code engine in Claude Desktop on 3P, receives its proxy from the app, which asks the OS about the inference endpoint when a session starts. If the OS answers with a direct connection, the agent gets no proxy variables and connects directly. One exception applies: this does not hold if the OS has named an `http://` or `https://` proxy for that endpoint since Claude Desktop started.